An office manager likes the idea of having Claude tidy a cluttered project folder and follow up with suppliers, but one worry holds him back. He pictures an email going out with the wrong wording, or a file he needed vanishing while he is in a meeting.

Claude Cowork, the mode in the Claude desktop app for delegating tasks to Claude, keeps the user in control in three ways. Claude shows its plan before it starts. By default, it asks before taking actions that matter, namely sending, deleting and sharing. The user can also steer at any point.

For this job, he reads the plan first and corrects anything that looks off. With the default behavior in place, Claude asks him before it sends a supplier email or deletes a file. If priorities change midway, he can step in and redirect the work.